Keeping personal finance records in order is one of the jobs a PocketSmith user can do through Claude. Bank feeds can be synced, files managed, transactions categorized and new category rules created. PocketSmith lists these four upkeep tasks among the abilities of its full-access connector in the Claude marketplace, which is named PocketSmith Complete Access.